**Agent ID or session ID: which call takes which?**

*I'm wrapping Claude Managed Agents in a small Go package and I keep mixing up the two IDs. Is there a rule for remembering?*

Follow the namespace in the Anthropic Go SDK. Calls that manage the agent's lifecycle are under `client.Beta.Agents` and receive an agent ID. These include `Update`, `Archive` and `Versions.ListAutoPaging`. Sending events, such as a user message, is under `client.Beta.Sessions.Events` and receives a session ID.

| Call | ID after `ctx` |
|---|---|
| `client.Beta.Agents.Update` | `agent.ID` |
| `client.Beta.Agents.Archive` | `agent.ID` |
| `client.Beta.Agents.Versions.ListAutoPaging` | `agent.ID` |
| `client.Beta.Sessions.Events.Send` | `session.ID` |

The agent is the persistent, versioned definition that you create once and reference by ID. A session is started from an existing agent, and it is where events are sent.